Claude Fable 5 achieved 72.9% at Max effort on CursorBench, setting a new high for that evaluation. CursorBench is the internal benchmark that Cursor, maker of an AI coding agent, uses to evaluate models on tasks simulating real developer work. The score was reported in Anthropic's customer story about Cursor dated July 17, 2026.